**Q: What financial content does a CIM built with cim-builder include, and what gets pushed to the back?**

In the structure used by the cim-builder skill from Anthropic's Investment Banking plugin, the Financial Overview of a Confidential Information Memorandum (CIM) covers a historical income statement for 3-5 years; revenue analysis by segment, geography and customer type; an EBITDA (earnings before interest, taxes, depreciation and amortization) bridge and margin analysis; a balance sheet overview; a cash flow summary; capital expenditure history; and working capital analysis. The management forecast or budget appears there too, if it is included.

At the back, the Appendix holds detailed financial statements, an anonymized customer list, a product catalog and management bios.